**`CLAUDE_CODE_DISABLE_BG_EXIT_HANDOFF`**

Setting `CLAUDE_CODE_DISABLE_BG_EXIT_HANDOFF` to `1` makes the process of a Claude Code background session stop the commands it started instead of carrying them over.

```text
CLAUDE_CODE_DISABLE_BG_EXIT_HANDOFF=1
```

Without it, background shell commands and background subagents that Claude started move to the session's next process when the current one stops or restarts. To stop commands and subagents that have already carried over, delete the session. Background sessions are part of agent view, which is in research preview.